How much of a Shortcut workspace Claude can read or alter depends on the person who is using it. Claude's view stops where that person's view stops, and the same boundary applies to changes, because Claude works with that individual's account and permissions. This access rule appears in the Claude marketplace listing for the Shortcut plugin.